**Questions about finishing a review with the prior-auth-review-skill**

The prior-auth-review-skill in Anthropic's anthropics/healthcare repository directs Claude through a payer's review of prior authorization (PA) requests. Its README says the skill generates draft recommendations only, which appropriate professionals must review and confirm before they become final. These answers cover the end of a run.

**What must be verified before the workflow is complete?**
Four quality checks apply. All required waypoint files (the JSON files under `waypoints/` that hold the assessment and the decision) must have been created. The decision needs a clear, documented rationale. Every required field has to be populated, and the output files must have been generated successfully.

**What appears in the final summary?**
The skill calls for a concise completion message containing the request details: ID, member, service and decision outcome. For an approved request it adds the authorization number and validity dates. The message also names the files generated, meaning the waypoints and the notification, and gives next steps based on the decision type.

**Which options does the user have afterward?**
There are three: view the decision letter, start a new PA review, or exit.

**How can a reviewer tell which data sources were consulted?**
During the run, Claude is required to display a notification before and after each MCP call. The skill says these messages provide an audit trail of all data sources consulted and demonstrate how thorough the review was. It also credits them with making AI decision-making transparent and explainable and with helping users understand what information drives the recommendations.